**`behavior` in a PermissionRequest decision (Claude Code)**

The `behavior` field sits in the `decision` object returned by a Claude Code `PermissionRequest` hook, a hook that runs when Claude Code is about to ask for permission to use a tool. Setting it to `"allow"` grants the permission, and setting it to `"deny"` denies it. An `"allow"` has a limit: the hook can't approve something that a deny rule refuses. The exception is when a mod, a plugin that registers hooks as JavaScript functions, overrides that rule.